Ten to fifteen minutes per rejected item, 50-75 rejected items in a typical audit, and thousands of audits each year: that was the workload created when clients submitted the wrong documents and auditors had to compose rejection emails manually, frequently with a senior auditor reviewing them. Anthropic's case study gives these figures for the accounting firm Armanino in the period before its Claude-powered document request tool.